**I'm nervous about handing my email login to an AI. If I add the Titan Email plugin, do I have to give Claude my Titan password?**

You don't. Titan MCP, the integration that the Titan Email plugin uses to connect Claude to a Titan business email account, relies on OAuth 2.0 for authorization. The plugin's listing in the Claude marketplace states plainly that "Claude never receives your Titan password." Claude still gains access to your email, calendar availability, tasks and contacts through the connection, but the password itself is not passed to it.